On the server of a community theatre sits a PDF of this season's script. The stage manager wants a Java helper that hands the script to Claude and keeps some handle to it, so that later messages about cues and props can point at it.

The Claude Files API provides that handle. In the Java SDK, `client.files().upload(...)` takes a `FileUploadParams` object that names the file, and it returns a `FileMetadata` object. Calling `id()` on that object gives the identifier of the uploaded file.

```java
import com.anthropic.models.files.FileMetadata;
import com.anthropic.models.files.FileUploadParams;
import java.nio.file.Paths;

FileMetadata meta = client.files().upload(
    FileUploadParams.builder()
        .file(Paths.get("/path/to/doc.pdf"))
        .build());
System.out.println(meta.id());
```

The helper saves the value of `meta.id()` beside the script's title. The Files API is out of beta, so the call carries no beta header, provided the project uses Java SDK 2.56.0 or later.